"I only see the first draft," says Leo's co-author. Leo invited her to his Claude chat on Monday, then spent two more days revising their grant proposal in the same conversation. None of that later work shows up for her.

A Claude chat shared with specific people is a snapshot, frozen at the moment it was shared. Messages sent afterward stay invisible to invited people until the sharer refreshes it. Leo doesn't need to start over: he opens the chat on claude.ai on the web, clicks "Share" to bring up the share dialog and clicks "Update shared chat."

The current state of the chat then replaces the old snapshot. The replacement applies to everyone who has access, so anyone else Leo invited will see the newer messages too.